To test a month-end royalty summary for an indie book publisher, a developer keeps editing the cron expression to a time two minutes away, waiting, and then changing it back. Once, the real schedule was never restored.

A manual run removes that workaround. In Claude Managed Agents (beta, `managed-agents-2026-04-01`), a deployment bundles an agent, an environment, starting events and a schedule, and it can also be triggered on demand through `POST /v1/deployments/{deployment_id}/run` or the Python SDK:

```python
client.beta.deployments.run(deployment.id)
```

The call creates a session immediately and writes a deployment run record with `trigger_context.type: "manual"`, whereas scheduled firings show `"schedule"`. It is meant for testing a deployment before committing to the schedule, and it works even while the deployment is paused, so the developer can pause, test and unpause when satisfied. Manual runs do not emit `deployment_run.*` webhook events, so a handler for those events stays silent during the test.